The guardrail check in the Claude for commerce merchant agent runs twice for each proposed write. It runs first when the write is staged as a change for the operator to preview, and it runs again when that change is applied, so clearing the first round is not sufficient. Examples of guardrails are maximum price move, promotion depth, restock size, campaign budget, and protected fields. The merchant agent is the store-side agent of this open-source blueprint for commerce agents on Claude.